**Design Note: Building an Eval to Pass Its Own Health Check**

An eval health checklist for Claude API work does two jobs. For an eval that already exists, it is a verification pass, run before anything is built on top. For an eval being written, every item is a construction requirement: the runner, the grader and the case set should satisfy it by default, without waiting for a reviewer to point out the gap.

Designing to the checklist means answering its five questions while building:

- **Task design:** are the cases right?
- **Harness design:** is the scaffolding around the model right?
- **Metrics hygiene:** are cost and latency being measured correctly?
- **Grader design:** is the scoring right?
- **Detectability:** does the eval carry enough signal to see the change that the decision depends on?

Task design focuses on the cases and has three parts. One is what each case asks. Another is what counts as a correct answer. The third looks past individual cases to the set as a whole and asks whether it can tell apart the systems being compared.

Building carefully does not remove the need for a final pass. Whether the eval is new or inherited, the checklist is run once more before the first full paid pass and again before round 1 of a hillclimb, the iterative process of tuning against the eval's score. Skipping that gate is costly, because climbing on a broken eval multiplies its misdirection. The rounds raise a number tied to an artifact, and no shippable improvement comes out of them.